**Timing data for a Managed Agents session thread**

Timing statistics for a session thread, that is, for one thread within a session, have their own object type in the Claude API's beta sessions API. A developer working with Managed Agents who is looking for a thread's timing figures, as opposed to its status or its token usage, needs the object named `BetaManagedAgentsSessionThreadStats`.